**Which part of an advisor consult costs the most**

The tokens that the advisor model generates are its biggest expense. In the beta advisor tool of the Claude API (`advisor_20260301`), a lower-cost executor model pauses during generation to get strategic guidance from a stronger advisor model, and the length of that guidance drives advisor spending more than anything else. A team reviewing its costs should therefore look at advice length first. One setting that looks relevant will not help: the request's top-level `max_tokens` does not bound advisor output.